If a Zoom Contact Center integration acts differently once a release is out, new SDK defaults in channel behavior are one likely explanation. Another is a deprecated callback that has been changed or removed, and a third is the arrival of a minimum version enforcement date. The partner-built Zoom plugin for Claude names these under "Behavior Changed After Release" in its troubleshooting guide, "Common Drift and Breaks".